**A ten-minute tour of `ant`, driven by its own help text**

You can learn the layout of the Anthropic CLI without a manual, because `ant` describes itself. This tour assumes that it is installed and has credentials.

**Minute 1: see the resources.** Run `ant --help`. It prints the Claude API resources that the CLI knows about.

**Minute 3: drill into one.** Any subcommand followed by `--help` shows its flags:

```sh
ant messages create --help
```

**Minute 5: make real calls.** Models and messages are not beta resources, so their names stand alone with no prefix:

```sh
ant models list
ant messages create --model claude-opus-5-6 --max-tokens 1024 --message '{role: user, content: "Hello"}'
```

The first line lists models. The second sends one user message to `claude-opus-5-6`.

**Minute 7: notice the pattern.** Both commands fit a single template, `ant <resource>[:<subresource>] <action> [flags]`. A resource comes first, a colon attaches a subresource when there is one, and the action follows after a space.

**Minute 9: cross into beta.** Six resource families sit behind `beta:`, namely agents, sessions, environments, deployments, vaults and memory stores. Two examples, with IDs shortened:

```sh
ant beta:agents retrieve --agent-id agent_01...
ant beta:sessions:events list --session-id session_01...
```

The first fetches one agent by ID. The second uses every slot in the template: `sessions` is the beta resource, `events` is its subresource, `list` is the action, and `--session-id` is the flag that says whose events to show.